The load tests that a site-reliability assistant launches run for several minutes. The developer already replies immediately that the test has started, but can't see how to tell Claude which earlier request the finished numbers belong to.

Async tools on the Claude Messages API use the call's own ID for this. Claude's `tool_use` block had an `id`, and the application's first answer, a `tool_result` with `status: "running"`, carried it as `tool_use_id`. Any result sent afterward for that call is a late result: a new `tool_result` block with the same `tool_use_id`, added to the application's next `user` message.

```json
{
  "type": "tool_result",
  "tool_use_id": "toolu_01",
  "content": "Job 31 finished: checkout held up at 2,000 users; search timed out at 1,400."
}
```

This block has no `status`, which is allowed because it is the call's final result. A late result that reports progress while work continues carries `status: "running"`.